**Q: My understanding is that Read AI tells people when it's capturing a meeting rather than recording quietly. Have I got that right?**

Yes, according to Read AI's listing in the Claude marketplace. The listing describes the AI meeting notetaker as "built consent-first" and explains that participants are notified when meetings are captured. It also states that enterprise-grade privacy, security and compliance controls govern how meeting data is handled, and it cites SOC 2 Type II in connection with those controls. These are the listing's own claims about Read AI, the platform that brings meeting notes, transcripts, summaries and action items into Claude.